**Worked example: from an interview note to a ranked finding with synthesize-research**

Suppose a product manager pastes a set of interview notes into synthesize-research, the research skill in the product-management plugin of Anthropic's anthropics/knowledge-work-plugins repository. The scenario is hypothetical, and it follows one observation through the skill's instructions.

*Extraction.* One participant says they check a report weekly, but the notes show them copying its numbers into a spreadsheet instead. The skill tells Claude to extract six things per source. The mismatch belongs under behaviors, meaning what users actually did versus what they said they do. The spreadsheet workaround is a pain point, a category that also holds frustrations and unmet needs. Claude would also record key observations, verbatim quotes, positive signals, and context such as user segment, use case and experience level.

*Coding.* The observation is tagged with descriptive codes. Several codes are better than too few, because merging later is easier than splitting. Related codes from all the interviews are then grouped into a candidate theme that says something important about the research question.

*Placement.* If many participants share the workaround and the impact is high, the priority matrix makes it top priority. Few participants with high impact would make it important for specific segments. Many participants with low impact would make it a quality-of-life improvement, and low on both would mean note but deprioritize.

*Write-up.* The theme becomes one of the 5 to 8 key findings the skill aims for, ordered by frequency x impact. It gets a one-sentence statement, attributed evidence, frequency, impact and a confidence level of High (strong evidence), Medium (suggestive) or Low (early signal).